Minutes from a neighborhood association's meetings are exposed as resources on a Model Context Protocol (MCP) server. For the monthly newsletter, the developer has been pulling the text out of each resource by hand and gluing it onto a prompt string.

With the Anthropic TypeScript SDK, the beta helper `mcpResourceToContent()` does the conversion. Read the resource, then place the converted value in a user message's `content` array beside a text block that holds the instruction:

```typescript
import { mcpResourceToContent } from "@anthropic-ai/sdk/helpers/beta/mcp";

const resource = await mcpClient.readResource({ uri: "file:///path/to/doc.txt" });
await anthropic.beta.messages.create({
  model: "claude-opus-5-6",
  max_tokens: 1024,
  messages: [
    {
      role: "user",
      content: [
        mcpResourceToContent(resource),
        { type: "text", text: "Summarize this document" }
      ]
    }
  ]
});
```

`mcpClient` is the connected MCP client and `anthropic` is the SDK client. If the Claude API doesn't support the value, for example because of its MIME type, the helper throws `UnsupportedMCPValueError`.